**The judge model in the Claude Cookbook RAG guide's end-to-end evaluation**

The end-to-end evaluation in the Claude Cookbook guide "Retrieval augmented generation" (published July 2, 2024) uses a Claude model as a judge. Retrieval augmented generation (RAG) lets Claude draw on a knowledge base when answering. For each test question, the judge compares the Generated Answer, produced by the RAG pipeline, with a reference called the Correct Answer. Claude 3.5 Sonnet was the judge in the recorded run. Its verdict is XML holding an explanation and a true or false flag:

```xml
<content><explanation>...</explanation><is_correct>true</is_correct></content>
```